"Which property marks my tool as slow?" asks the author of an editor plugin, whose coding agent on `claude-opus-5-6` runs test suites that take minutes. She has searched the tool definition for a background or non-blocking switch.

There is none. With async tools on the Claude Messages API, a custom tool keeps its ordinary `name`, `description` and `input_schema`:

```json
{
  "name": "run_tests",
  "description": "Run the test suite of one package. A run takes minutes.",
  "input_schema": { "type": "object", "properties": { "package": { "type": "string" } }, "required": ["package"] }
}
```

A call becomes async through its answer: a `tool_result` with `status: "running"`, followed later by another `tool_result` for the same call. The request also declares `{ "type": "wait_20261101", "name": "wait" }` in `tools`.

Only custom tools that the request defines qualify. Calls to server tools, MCP connector tools, or Anthropic-schema client tools such as bash can't be async. The model must be Claude Opus 4.8 or newer.